Fewer setup steps matter to a two-person team whose language-learning flashcard generator lives entirely in pods on Amazon EKS. They would prefer not to add an AWS token call to their code just to sign in to Claude.

Workload Identity Federation for the Claude API offers a second AWS path for this case. A workload in an EKS pod can skip the STS call: Kubernetes projects an OIDC-compatible service-account token into the pod, and the Anthropic SDK reads it from a file path. The mechanism is the same as WIF with Kubernetes, and it takes two fewer AWS configuration steps than the STS path.

It has conditions. It works only inside a pod, the EKS cluster must have an IAM OIDC provider enabled, and the team needs `kubectl` access to the cluster. A future job on Lambda, EC2 or ECS would use the recommended STS `GetWebIdentityToken` path.